# How to diagnose a first run of the Chat SDK × Claude Managed Agents quickstart

These checks cover early failures in `managed-agents/chat-sdk`, the research-analyst demo in anthropics/claude-quickstarts that pairs Vercel's Chat SDK with Claude Managed Agents.

1. **Check whether everything returns 404.** If the very first request and all later ones fail with a generic `404 not found`, the org has no Managed Agents access. The SDK attaches the `managed-agents-2026-04-01` beta header to every call. The code is not at fault; switch to an org that has access.
2. **Check the agent ID.** `400 Invalid agent ID` points to `.env`, which still contains the `agent_...` placeholder. Paste in the value that `npm run setup` printed.
3. **Watch how replies appear.** Replies that arrive without streaming have two possible causes. Either session streaming is not enabled for the org, so no `event_start` ever arrives, or the SDK in `node_modules` predates 0.109.0 and does not know `event_deltas`. Everything else keeps working in both cases.
4. **Use fresh IDs when testing with `curl`.** Replaying an identical request yields an empty assistant turn, since the Chat SDK dedupes processed message IDs through its state adapter. Give each request a new message `id`, as the `useChat` client always does.
5. **Interpret a 401.** `/api/chat` answers 401 when `getUser`, the function that identifies the caller, returns `null` or throws. The shipped demo never does this, so a 401 appears only after real auth is wired in.

That real auth is required for production. `getUser` is the only thing between the public internet and the API budget, so it should perform a real session lookup and return `null` for anonymous requests. Spend needs a gate behind auth as well: an allowlist check on the resolved user ID in `getUser`, or per-thread rate limiting in the message handler.